**Q: Does Anthropic have anything for IT admins on moving an org over to the new unified Claude?**

Yes. Anthropic offers an on-demand webinar called "Unified Claude: Security and admins Q&A session". It is aimed at admins and security teams, and it gives guidance on how to migrate an organization to unified Claude before the separate chat and Cowork experience is deprecated. The featured speakers are Amelia Pedone, from Customer Success at Anthropic, and Abel Ribbink, from Applied AI, Security at Anthropic. Anthropic says attendees should come away knowing exactly how to make the switch, as well as why one unified Claude is simpler for a team and easier to govern.